**Q: Zoom Meeting SDK event names for joins, leaves, who's talking, and errors?**

The Embed Meetings guide in the Zoom plugin from Anthropic's knowledge-work-plugins repository registers all four with `client.on()`. The 'user-added' event signals that a user joined, and 'user-removed' signals that a user left. For the person speaking, use 'active-speaker', whose payload includes `userId`. SDK errors arrive through 'error'. Each handler receives a payload, which the guide's example logs:

```javascript
client.on('user-added', (payload) => {
  console.log('User joined:', payload);
});

client.on('user-removed', (payload) => {
  console.log('User left:', payload);
});

client.on('active-speaker', (payload) => {
  console.log('Active speaker:', payload.userId);
});

client.on('error', (payload) => {
  console.error('SDK Error:', payload);
});
```